**Can a message come back after I delete the Claude Tag session?**

*If I delete a thread's session via the API and a teammate then @-mentions Claude there, will it still see the old messages?*

Yes. Deleting a session through the Compliance API (beta endpoint, Enterprise plan with the API enabled) doesn't touch Slack, so the thread's messages and files stay where they are. The next mention of Claude in that thread starts a new session, which rereads the thread, Claude's own earlier replies included. To stop a message from landing in the new transcript, delete it in Slack first. You need both steps, since removing a message in Slack doesn't take it out of a transcript that already contains it.